A pub-trivia service keeps one long session going all season, and the lead agent starts a fresh question-writing helper for each quiz night. Twenty-two finished helpers now sit idle, and the developer assumed that finished ones stopped counting.

They still count. A Claude Managed Agents (beta) session can have at most 25 child threads at a time, and idle threads count until they are archived; the primary thread doesn't count. Archiving is optional, but it frees a finished thread's place. In Python, for an `idle` thread:

```python
archived = client.beta.sessions.threads.archive(thread.id, session_id=session.id)
print(archived.status, archived.archived_at)
```

Threads of a workflow run, started by a program that the primary thread's agent writes, are the exception. The server archives them itself, the client can't archive them while the run is open, and they are exempt from the limit.